A platform engineer has just added a data catalog plugin to Claude for his team. Before telling colleagues to rely on it, he wants proof that the link works. If it fails, he wants to know whether the server, the login or the catalog access is at fault.

The DataHub Cloud plugin from the Claude marketplace on claude.com includes `datahub-setup` for this job. It verifies and troubleshoots the DataHub Cloud connection, and it is meant for use when a user wants to set up DataHub. It confirms three things:

- The MCP server is reachable.
- Authentication is working.
- Claude can access the catalog.

These checks matter because the plugin's catalog search, lineage tracing, data quality checks and SQL writing go through the DataHub Cloud MCP server. The engineer uses `datahub-setup` during setup to confirm the connection or to troubleshoot it.